**Keeping a Claude Fable 5.2 service running while a history bug is fixed**

A live service on Claude Fable 5.2 starts returning 400 errors because its code edits earlier turns, invalidating thinking blocks. Resending the same body won't help. The team can buy time by letting the API discard those blocks, accepting that output tokens may rise and watching `input_transformations` for what gets dropped. That temporary mode uses the `thinking-binding-controls-2026-08-01` beta header and `prefix_mismatch_behavior` set to `"drop_block"`. It isn't meant as a long-term setting. The default reports each mismatch as a 400 error to monitor:

```text
prefix_mismatch_behavior: "error"
```